`fallback-credit-2026-06-01` is the earlier-dated beta header for fallback credit, and every supported platform lists it as an alternative to `fallback-credit-2026-07-01`. That covers the Claude API, Claude Platform on AWS, Microsoft Foundry, Amazon Bedrock, Amazon Bedrock (bedrock-runtime) and Claude Models on Google Cloud in its Anthropic managed and Google managed forms. Fallback credit is a Messages API beta: a refusal returns a token, and a retry on another model that sends it is billed as if the conversation had been on that model from the start.